**Q: After a BigQuery query completes, can I see how many bytes were billed and whether it hit the cache? I believe that's in the job's statistics.**

That is where it is. According to the bigquery-api skill in Anthropic's claude-tag-plugins repository, a finished BigQuery query job carries a `statistics.query` object. It includes `totalBytesBilled` and `cacheHit`, the two fields you are after, along with `totalBytesProcessed`, `totalSlotMs`, `numDmlAffectedRows` and `queryPlan`, a breakdown of the query by stage. A job's `statistics` come back from `jobs.get`, the status-polling method at `GET /projects/{p}/jobs/{jobId}`, where `{p}` is the project.